A translation agency's staffing app has two forms, one for bringing in a new linguist and one for changing an existing colleague's access level. The developer wonders whether each form needs its own list of choices.

One list covers both. For a Claude Enterprise (claude.ai) organization, the Admin API assigns just two roles, `user` and `managed`, whether the call creates an invite (`POST /v1/organizations/invites`) or updates a member (`POST /v1/organizations/users/{user_id}`). `user` is a standard member, while a `managed` member's permissions come from the custom roles attached to their groups.

That link to groups changes the scopes. `write:members` is enough for `user`, but picking `managed` requires a key that also holds `write:rbac_groups`. The administrative roles are assigned in claude.ai organization settings. Role updates return 400 where the identity provider manages roles through advanced SSO or advanced SCIM provisioning.